Diego supports a farm equipment dealer that demonstrates machinery over video in its web portal. Many customers connect for the first time from unreliable networks and unfamiliar devices, and he would like to catch trouble before the call starts.

The `zoom-meeting-sdk-web` skill in the partner-built Zoom plugin describes an optional preflight gate for unstable first-join environments. It uses Zoom's Probe SDK, which validates browser, device and network before a join. The checks run before `ZoomMtg.init()` or `client.join()` is called in the Zoom Meeting SDK for Web, in three steps. First, run the Probe permissions, device and network diagnostics. Second, apply a readiness policy with one of three outcomes: `allow`, `warn` or `block`. Third, continue to the Meeting SDK join only for `allow` or an approved `warn`. A customer whose result is `block`, or an unapproved `warn`, does not proceed to the join.